**Fewer questions while comparing suppliers**

A purchasing assistant has Claude visit a dozen supplier websites to collect prices. He used to stay nearby to approve each new site. Now most open without a question, though Claude stopped to ask when a link led to a bank.

For third-party (3P) deployments, Claude Desktop v19.28495.1 (2026-12-15) changed Auto in the built-in browser: Claude opens most new sites without asking, and still asks about banks and high-risk sites. Auto therefore suits his research, as long as he expects a question at those sites.

The same release changed Claude in Chrome, where the claude.ai Admin Console manages Claude Desktop. There, tasks in Auto use most sites without asking, and Auto's safety check judges what Claude does on them.